Nora shares one Bash script between her MacBook and a Linux server. It fills the bottom bar of Claude Code and checks the age of a saved file before running git. She tried the macOS command first with the Linux one as fallback, and the age calculation breaks on the server.

For a Claude Code status line script in Bash, the portable way to read the cache file's last-modified time is:

```bash
stat -c %Y "$CACHE_FILE" 2>/dev/null || stat -f %m "$CACHE_FILE" 2>/dev/null || echo 0
```

Here `stat -c %Y` is the Linux form and `stat -f %m` is the macOS form. The Linux form must come first. On Linux, the macOS form prints a filesystem report to stdout before it fails. The surrounding command substitution captures that report, and the arithmetic breaks. The final `echo 0` supplies a number if both forms fail.